A device management engineer has been told to get the agency's threat-detection agent running where Claude executes its commands, which is the virtual machine inside Claude Desktop on Claude for Government. She needs to know which keys to push and where.

Running an approved vendor's endpoint detection and response (EDR) sensor in that virtual machine is in beta and requires Claude Desktop 6.6395.1 or later for macOS or Windows. She adds two keys:

- `coworkEDRIntegration`: the path of the vendor's package on the device
- `coworkEDRIntegrationVendor`: the vendor's ID

Both go beside `bootstrapUrl`. On macOS that means the computer-level profile, and on Windows the machine-wide policy.

She notes the effects in her change request. Once running, the sensor can send prompts, files and Claude's responses to that EDR vendor, and the **Allowed network hosts** setting doesn't limit the sensor's traffic.